The widest margin that Joe Renner, an applied AI researcher at the finance platform Hebbia, had measured on two of the company's benchmark tests came from a single model. Those tests were the question-answering and citation test over financial documents and the run through Hebbia's agent system. Hebbia's research team had not recorded a larger accuracy gain before. The result, reported on July 13, 2026, belonged to Claude Fable 5.